**Q: Okay, so my team just added the Pipe17 connector to Claude and I'm staring at an empty chat box. What sort of thing am I supposed to ask it?**

A: The listing for the Pipe17 connector in the Claude marketplace suggests four starting points. You can ask why an order is stuck and which exceptions it has. You can ask how much inventory a SKU (a stock-keeping unit, meaning one product identifier) has at every location. Asking how your routing rules are set up is a third option. The fourth concerns integrations: how a given field maps between Pipe17 and a system connected to it. Each of these draws on data that Claude reads from your account in Pipe17, the order management system.